**Tiny print on product labels: zoom in or keep the whole shot?**

*I send packaging photos to Claude Opus 5.6 through the Claude API. The ingredient list is small, so my plan is to crop everything away except those lines. Good idea?*

Only if the part you remove doesn't matter to the question. Claude's vision gives its best results on sharp images that aren't overly blurry or pixelated, and text you care about has to be legible and large enough to read. You're right to worry about the small print. The mistake would be cutting out key visual context purely to make the letters bigger. If the brand name or the label's layout helps answer your prompt, leave it in the frame and supply a clearer photo.